**Which stop reasons an agent loop with server tools needs**

Suppose an agent built on the Claude Messages API offers Claude both web search, a server tool, and a weather lookup that the application runs itself, a client tool. When Claude stops so that the application can run the weather lookup, the response has `stop_reason: "tool_use"`, and this case never appears as a pause. The loop needs a second branch because it includes a server tool, whose server-side sampling loop can reach its iteration limit. That branch handles `pause_turn`.